A staff engineer looks after a dozen code repositories and has to pick one for her team's first serious work with AI agents. Anthropic's "The path to an AI-native SDLC" (December 17, 2026) recommends starting with a repo where it is easier for Claude to act with full context. Its example is a repo that has a corrected and merged repo map and a short, shared `CLAUDE.md` file.

Two more conditions apply. She should be able to track all sessions in that repo, so that the team can produce evals (test cases that define correct results for the team) and iterate downstream. Claude should also be able to connect to the tools the coding team uses, whether internal tools or third-party plugins. Together these serve the article's prerequisite that agents can read and check the codebase and ticket systems.